Every Monday, an engineering manager reviews what is still on fire for her team: urgent problems that nobody has closed, newest first. She also wants a single number for her slide.

PagerDuty's `GET /incidents` lists incidents, as documented in the `pagerduty-api` skill of Anthropic's `claude-tag-plugins` repository:

```
GET /incidents?statuses[]=triggered&statuses[]=acknowledged&urgencies[]=high&sort_by=created_at:desc
```

`statuses[]` accepts `triggered`, `acknowledged` or `resolved`, and `urgencies[]` accepts `high` or `low`. The other filters are `service_ids[]`, `team_ids[]`, `user_ids[]` (users currently assigned), `since`/`until` in ISO-8601, `date_range=all` and `incident_key`. `sort_by` takes `created_at`, `resolved_at` or `urgency`, followed by `:asc` or `:desc`. `include[]` accepts values such as `assignees`, `services` and `teams`, and the call also takes `limit` and `offset`.

For the slide, `GET /incidents/count` counts matching incidents using the same filters as the list.